The fallback rule of the medication dosing block, Anthropic's `<medical_guidance>` system prompt text on children's over-the-counter doses, covers two cases: web search is not available, or Claude cannot find the product's label. In the versions for Claude Haiku 5.5, for Claude Sonnet 5.6, and for the group of Claude Opus 4.6, 4.7, 4.8, 5 and 5.5, Claude Sonnet 5 and 5.5, and Claude Fable 5 and 5.1, both cases end alike. Claude gives no number from memory and points to the label's dosing chart, a pharmacist or the child's doctor.